The logs of a hotel concierge assistant show "not found" errors that quote a long identifier. Searching the codebase for it turns up nothing, because the configuration holds only a value starting with `wrkspc_`.

The mismatch is expected. When the `anthropic-workspace-id` header names a workspace outside the reach of the Developer API key, the Claude API returns a 404 `not_found_error` with this message:

```
Workspace `<uuid>` not found.
```

The message identifies the workspace by its UUID, not by its `wrkspc_` ID. Possible causes include a workspace that doesn't exist and a key that works only in another workspace. With a key scoped to the organization, it can also mean that the key's owner can't access the named workspace. The developer should compare the header with the **ID** column on the Claude Console's Workspaces page, then check the key's scope and its owner's access.